**Q: Autocompact thrashing in Claude Code. Can I just give it more room before it compacts?**

Possibly, depending on your current setting. `Autocompact is thrashing` appears when automatic compaction succeeds but the context refills to the limit straight away, several times in a row. Raising the auto-compact window is one of the recovery steps.

Check the current value at the Claude Code prompt first:

```text
/autocompact
```

If the output reads `auto (400k tokens)`, raise the auto-compact window to 1M:

```text
/autocompact 1M
```

Then send your prompt again. Other fixes reduce what fills the context, such as reading a big file in smaller chunks or moving that work to a subagent with its own context window.